While configuring backup models for a legal-research assistant, Amara wants each backup attempt to have its own settings. She wonders which settings she may change per backup, and what happens if she adds one of her own.

In the Claude API's beta Messages API, each entry in the `fallbacks` chain on a `/v1/messages` request is a `BetaFallbackParam`. The chain lists the substitute models tried when the requested model declines for policy reasons. In each entry `model` is required, and there are four override fields: `max_tokens`, `thinking`, `output_config` and `speed`. An override sets the corresponding parameter for that attempt only, and it is validated as if the request were made to the entry's `model`. Any other key is rejected at parse time.

```json
{ "model": "<substitute model>", "max_tokens": 1024, "speed": "standard" }
```

Amara's overrides must therefore be valid for the substitute model she names.